Claude Platform on AWS and Claude Models on Google Cloud (Anthropic managed) match the Claude API in their support for Agent Skills, the modular packages of instructions and resources that extend Claude. On each of the three platforms the availability is:

| API | Status | Models |
| --- | --- | --- |
| Messages API | Available | All models |
| Managed Agents | Available | All models |

Neither cloud platform narrows the choice of API or model for Skills.